# Pairing session: Mara and Dev get a first reply from Claude Opus 5.6

Mara had a Python helper written with the official OpenAI SDK and wanted to see how Claude Opus 5.6 answered the same prompts through Anthropic's OpenAI SDK compatibility layer.

**Mara:** My helper posts to the Responses API. Do I only change the URL?

**Dev:** No. The compatibility layer doesn't support `POST /v1/responses`. Move the call to Chat Completions, `POST /v1/chat/completions`, then change the base URL, the key and the model name.

They ended up with this:

```python
import os

from openai import OpenAI

client = OpenAI(
    api_key=os.environ.get("ANTHROPIC_API_KEY"),
    base_url="https://api.anthropic.com/v1/",
)

response = client.chat.completions.create(
    model="claude-opus-5-6",
    messages=[
        {"role": "system", "content": "You are a chess coach."},
        {"role": "user", "content": "What is a fork?"},
    ],
)

print(response.choices[0].message.content)
```

**Mara:** What goes in `ANTHROPIC_API_KEY`?

**Dev:** A Developer API key from the Claude Console. Check what kind yours is. A personal or service account key scoped to the organization also needs `anthropic-workspace-id` sent as a header on every request, and a default header on the client handles that.

**Mara:** I used to pass a `temperature` of 0.2. You dropped it.

**Dev:** On Claude 4.7 and later models, which includes Opus 5.6, and on Claude Mythos Preview, any `temperature` below 1 comes back as a 400 error. So does a `top_p` that isn't `0.99`. Send neither field.

**Mara:** Would it be harmless on a model that accepts them?

**Dev:** Not always. Depending on the model, setting either one away from the Claude API's default can yield text that lacks the text watermark. Anyone relying on the watermark should omit both.